**Q: I like the Sentry screen where I pick columns and query across all our projects. What is the API equivalent?**

That UI feature is called "Discover" or "Explore", and its endpoint is `GET /api/0/organizations/{org}/events/`, a cross-project, column-selectable event query. According to the sentry-api skill's reference in Anthropic's claude-tag-plugins repository, you choose columns with the repeatable `field` parameter, using values such as `title`, `count()` or `p95(transaction.duration)`.

The other parameters are `query`, `sort`, `per_page`, `project`, `environment`, `dataset`, and a time filter given as either `statsPeriod` or `start`/`end`. For `dataset`, the values are `errors`, `logs`, `profile_functions`, `spans`, `tracemetrics` and `uptime_results`. The values `transactions` and `discover` are legacy.

```
GET /api/0/organizations/acme/events/?field=title&field=count()&dataset=errors&statsPeriod=24h
```